Diego, a DevOps contractor, wants Claude to invent test tasks for his AWS coding prompt. He needs small tasks in a fixed shape, and his one-line request for "some test cases" specifies neither.

Claude Academy's "Building with the Claude API" course sends this prompt from Python:

````python
prompt = """
Generate an evaluation dataset for a prompt evaluation. The dataset will be used to evaluate prompts that generate Python, JSON, or Regex specifically for AWS-related tasks. Generate an array of JSON objects, each representing task that requires Python, JSON, or a Regex to complete.

Example output:
```json
[
  {
    "task": "Description of task",
  },
  ...additional
]
```

* Focus on tasks that can be solved by writing a single Python function, a single JSON object, or a single regex
* Focus on tasks that do not require writing much code

Please generate 3 objects.
"""
````

It states what the dataset will evaluate, shows the expected format, limits tasks to one function, object or regex without much code, and fixes the count at 3. Diego can reuse that structure.